For working with a nonprofit's donations from Claude, the tools named `create_donation`, `get_donation`, `count_donations` and `delete_donation` appear together in one Claude marketplace listing. Alongside them are `get_deposit` and `get_invoice`, plus `create_payment_source` and `get_dafpay_components`. All of these tools belong to Chariot, the plugin for managing a nonprofit's DAF donations and deposits.